`Unable to read managed policy settings.` is a Claude Code startup error for machines where an organization deploys managed settings. It appears when one deployed source exists but couldn't be read, for a reason such as an I/O error, and no other admin source supplies a policy. Claude Code exits instead of running without whatever policy that source may carry. From v2.1.285, a read that the operating system denied doesn't cause it. The full message:

```text
Unable to read managed policy settings.
This machine may require organization login enforcement, but the policy file failed to load.
Contact your administrator.

Detail: <source>: <reason>
```